# Browser Support and Runtime Detection of SharedArrayBuffer in Zoom Web Apps

SharedArrayBuffer is a web API that gives JavaScript shared memory, and the Zoom Meeting SDK Web depends on it for features including background noise suppression and 720p video sending. Availability rests on two conditions: the page must be cross-origin isolated, typically through the COOP (`Cross-Origin-Opener-Policy`) and COEP (`Cross-Origin-Embedder-Policy`) headers, and the browser must support it.

On the browser side, the SharedArrayBuffer guide in the partner-built Zoom plugin (anthropics/knowledge-work-plugins) lists full support with COOP/COEP from version 92 of Chrome, Edge and Android Chrome, from version 79 of Firefox, and from version 15.2 of Safari and iOS Safari. These thresholds matter when headers are present yet SharedArrayBuffer is still unavailable. For that situation the guide names Chrome older than 92 or other browser limitations as the possible cause. It advises updating to the latest browser version, checking incognito browsing (some extensions can interfere), and confirming that neither of the two headers is missing.

Two expressions reveal the state of a page at runtime. `typeof SharedArrayBuffer === 'function'` tests whether the API exists, and `window.crossOriginIsolated` shows whether isolation is in effect. Both can be logged in the browser console:

```javascript
console.log('SharedArrayBuffer:', typeof SharedArrayBuffer === 'function');
console.log('Cross-Origin Isolated:', window.crossOriginIsolated);
```

The isolation flag also feeds a setting in the SDK itself. For development without the headers, the Client View accepts a `disableCORP` option in `ZoomMtg.init`, and the guide derives its value by negating the flag:

```javascript
ZoomMtg.init({
  disableCORP: !window.crossOriginIsolated,
  // ... other options
});
```